**When to set `input_type`**

`input_type`, the optional Voyage AI argument that labels text as a `query` or a `document`, is recommended for retrieval and search use cases. The embeddings guide in Anthropic's Claude Cookbooks advises specifying it when encoding queries or documents in order to enhance retrieval quality. The guide also states that embeddings generated with the argument and embeddings generated without it are compatible.